**Changing metadata after publishing an MCP server**

Metadata for an already published version cannot be edited in the MCP Registry, the Model Context Protocol (MCP) service that is still in preview. As with npm, what has been published for a version stays fixed. A publisher who needs to correct or extend the metadata therefore chooses a version string that is unique and submits it in a new `server.json`.